Late in the day Sofia, a backend developer, sends Claude a private message in Slack. Instead of an answer she gets: "I couldn't find a Claude Code environment for your account". Claude answered her in the team channel an hour earlier, so the mention of her account puzzles her.

The wording reflects how Claude Tag, which is Claude working in a Slack workspace, handles private messages. One-to-one DMs run on the user's own account rather than the organization's, and this reply means Claude couldn't resolve an environment for this DM.

The first step is to mention Claude again. If the same reply keeps coming back, Sofia should turn to the Claude Tag troubleshooting topic titled "I get an environment error in a DM".